Code sessions in Claude Desktop on 3P can show a split failure in which inference works but web fetches or MCP connections do not. Two explanations apply. The proxy resolved for the inference endpoint may not carry that other traffic. Alternatively, the answer for the inference endpoint was `DIRECT`, so the agent, the Claude Code engine running the session, has no proxy at all.